Notes from an old planning meeting at a museum-audio-guide company say that a second-opinion model "half pays for itself." A new hire wants to know where that line came from and whether it still applies.

It traces to an advisor pairing on Claude Platform, where an executor model consults an advisor model. In August 2026, on Anthropic's internal agentic-coding benchmark, a Claude Opus 5 executor used a pre-release snapshot of Claude Fable 5.1 as advisor. The executor spent $1.26 USD less per attempt than Claude Opus 5 alone at its default effort, and the consultations cost $2.47, so the saving covered about half of the advice. At $6.21 USD per attempt, it was the most accurate configuration measured at the time.

The result was specific to Claude Opus 5. A Claude Opus 5.5 executor later saved almost nothing from the advice.